An agent on Claude Fable 5 has drafted an email in the first hour of a long asynchronous job and still has much work left. The user needs that draft word for word now, and the agent needs to keep going. A client-side tool solves both needs: the agent passes the text as the tool's input, the application shows it unchanged, and the turn continues. This is the send-to-user tool, for example named `send_to_user`. Pair it with a system prompt instruction, because without one Claude Fable 5 rarely calls it.